A finance analyst reviewing her company's AI coding spend notices that the model reads vastly more than it writes, and that the gap has widened since the spring. She asks whether this is a quirk of her engineers or a wider pattern.

Anthropic's aggregate Claude Code data from March to September 2026 shows a wider pattern. Context per request, the material the model reads with each request, grew 2.6x over the period. The ratio of input tokens to output tokens moved from 189:1 to 324:1, meaning that by the end Claude Code was taking in 324 tokens for every token it produced, up from 189. Anthropic summarized the trend in its article on Claude Opus 5.5 and context-heavy sessions with the line "Simply put, Claude reads more tokens."